A contact-management product has an agent on the Claude API that tidies customer records: fixing capitalisation, filling in postcodes and occasionally deleting duplicates. Its eval reports one average across all cases, and the average looks excellent. Buried in the rows is a run in which the agent deleted a record that was not a duplicate.

Aggregation, the way per-case scores combine into a result, has to match the question being asked. The mean is right for typical-case quality, so it suits the capitalisation and postcode work. Rare high-stakes behaviours, such as data deletion or irreversible actions, need a different rule, because easy cases dilute a mean until the serious failure barely registers.

For the deletion behaviour, aggregate with fail-on-any, where one bad case fails the metric, or with worst-case, which reports the lowest score. Either reflects what matters there better than the average does.